**Federation profiles and workspaces in the Anthropic Terraform provider**

A federation profile, used as the credential for the Anthropic Terraform provider, acts in the workspace of its federation rule. Some rules cover all workspaces or more than one. In that case the workspace comes from the `workspace_id` setting in the profile file itself, and the provider block's `workspace_id` doesn't decide it. These statements apply unless the profile's only OAuth scope is `org:admin`, which makes the token an organization-level credential.